Photos of damaged bike parts go into a repair shop's diagnosis helper along with a short text question. Two submissions fail on the same afternoon. One carried several very large images. The other was small, but a bug had left out a required parameter.

The Claude API distinguishes these two faults in the request itself. A request that exceeds size limits returns HTTP 413 with the type `request_too_large`. A request with an invalid format or invalid parameters returns HTTP 400 with the type `invalid_request_error`. Neither error is retryable, so sending the identical request again accomplishes nothing; the request has to be changed first. For the 413, the helper compresses or resizes the images to shrink the input. For the 400, the developer validates the structure before sending, confirming that `model`, `max_tokens` and a non-empty `messages` array are present.